**Avoiding a lost tunnel connection when tightening egress on Helm**

Closing the direct route to Anthropic too early disconnects any MCP tunnel client that lacks the forward proxy's address, since such a client still goes straight to Anthropic. On a running Claude Enterprise stack deployed with Helm, hold back the egress policy edit that closes this route until each pod demonstrably connects through the HTTP forward proxy. A pod passes when both `relay.anthropic.com` hostnames have a `path` line naming the forward proxy and an `auth` line starting with `OK`. Those lines come from `/tunnel-client doctor`, run in each pod's `tunnel-client` container.